**Q: I keep seeing "the MCP Registry" and "an MCP registry" in discussions about the Model Context Protocol. I assumed that was sloppy capitalization. Aren't they the same thing?**

They are different things, and the capital letter carries meaning. "The MCP Registry", also called the "Official MCP Registry", is one specific service: the one that lives at `https://registry.modelcontextprotocol.io`. It is currently in preview, so breaking changes or data resets may occur before general availability.

An "MCP registry" with a lowercase "r" is a third-party service that provides an MCP Registry API, meaning an API that implements the OpenAPI spec defined by the MCP Registry. If a third party runs such a service, that service is an MCP registry, but it is not the Official MCP Registry.